The Claude for Government gateway address is the destination that the standalone Claude Code command-line tool must reach when it signs in through Claude for Government. The address is set in the managed settings that connect the tool to Claude for Government. Claude Code contacts it over HTTPS on port 443 for three purposes: sign-in, organization settings, and model inference. This concerns the standalone tool, as distinct from Code sessions inside Claude Desktop.